**Q: I'm on Claude Platform and have a token, but reading a flagged message via the Safety Cases API returns 403. What permissions does it want?**

Send an access token for flagged messages that meets two conditions. The token must have the `flagged_messages:read` scope, and the user or service account it belongs to must hold the admin role. Next, check `ANTHROPIC_API_KEY` and `ANTHROPIC_AUTH_TOKEN`, and unset them if they contain other credentials:

```bash
unset ANTHROPIC_API_KEY ANTHROPIC_AUTH_TOKEN
```

Network origin can matter as well. When your organization has an IP allowlist, the request has to be sent from an address on that list. These fixes are the ones for Claude Platform; on Claude Platform on AWS or Claude Models on Google Cloud (Anthropic managed), you review the access setup steps instead.